An engineer at a translation service has just learned that his company accepted the Platform Zero Data Retention terms. He wants to point every customer at a Covered Model right away through the default workspace in the Claude Console, and sort out who is eligible for zero data retention (ZDR) next week.

He needs to hold back part of that traffic. In an organization with Legacy ZDR, new workspaces follow the ZDR setting. Once the terms are accepted, the Covered Models named in those terms can be used in the organization's ZDR workspaces, and that means all of them, the default one included. Covered Model requests for customers who aren't eligible must therefore wait until their workspace has 30-day retention. Creating a new workspace doesn't solve this by itself, because it starts out following Legacy ZDR too.